**Telling Anthropic skills from custom skills on an agent**

When a Managed Agents agent is retrieved through the Claude API's beta Get Agent endpoint, the example response marks an Anthropic skill with `"type": "anthropic"` and a custom skill with `"type": "custom"`. The Anthropic entry has the `skill_id` `"xlsx"` at version `"1"`, and the custom entry has `"skill_011CZkZFNu9hAbo3jZPRgTmx"` at version `"2"`. Both are items of the `skills` array. The quoting differs by level: skill versions are strings, and the agent version is numeric.

```json
{"skill_id": "xlsx", "type": "anthropic", "version": "1"}
```

```json
"version": 1
```